`forward`, `reverse` and `unstranded` are the common strandedness values for an nf-core RNA-seq run, and one of them can be set by hand, for example `--strandedness reverse`, if detection fails. A failing STAR index has its own two fixes: raising memory with `--max_memory '64.GB'`, or supplying an index built earlier through `--star_index /path/to/star/`. These RNA-seq remedies are recorded in the troubleshooting reference of the nextflow-development skill in Anthropic's bio-research plugin.